Two pairs of Service names are possible for the egress gateway in self-hosted Claude Managed Agents installs that began on release 0.15.0 or earlier. The pair `cma-server` and `cma-server-egress` goes with `earlierNames: false` in the server values file:

```yaml
egress:
  gateway:
    serverService: cma-server
    serverEgressService: cma-server-egress
```

The pair `cma-onprem` and `cma-onprem-egress` goes with `earlierNames: true`. Leaving the names out of any sandbox values file that sets `egress.mode: gateway` makes `helm upgrade` fail. The keys that hold them are `serverService` and `serverEgressService`.